**Code review: an over-broad Claude API federation rule for an Azure managed identity**

A federation rule in Workload Identity Federation decides which Microsoft Entra tokens can be exchanged for Anthropic access tokens. A pull request proposes this `match` block for one inference worker whose tenant issues v2.0 tokens:

```json
"match": {
  "audience": "<APP_ID>",
  "claims": {
    "tid": "<TENANT_ID>"
  }
}
```

**Blocking: no workload is identified.** Any identity in the Entra tenant is able to request a token for the registered Claude API audience, so every such token satisfies both `audience` and `tid`. Without a match on `oid` (or on `azp`/`appid`), this rule authorizes all managed identities and service principals in the tenant. A wildcard or partial-GUID `subject_prefix` would have the same effect. Add the worker's full object ID as an exact value:

```json
"match": {
  "audience": "<APP_ID>",
  "claims": {
    "oid": "<MANAGED_IDENTITY_OBJECT_ID>",
    "tid": "<TENANT_ID>"
  }
}
```

A `subject_prefix` containing that complete object ID is equivalent to `claims.oid`, and the Claude Console wizard fills in both.

**Keep `tid`.** The author asked whether it is redundant, given that the issuer URL already pins the tenant. It serves as defense in depth: should someone edit the issuer record later, the `tid` match guards against that configuration drift.

**Keep `audience`.** It must be the exact `aud` from a decoded token, which for v2.0 tokens is the audience app registration's client ID. This is what turns away tokens meant for other applications.

**Follow-up.** The description mentions adding a second managed identity to this rule later. Give that identity its own rule, so that either workload's access can be revoked while the other keeps running.